`network.httpProxyPort` in Anthropic Sandbox Runtime (srt) can name an external proxy, and while it does, no per-command network allow list applies. Such lists depend on an invocation id carried in the proxy username, and the wrap gives an external proxy no username, so connections arrive without an id. Calls to `registerCommandNetworkLists` still succeed, with a one-line message about it under `SRT_DEBUG`, but each connection is decided as though no list existed.